**Same payer, different header rules**

Two Claude API requests can both be paid by the operator and still differ in what they must send. The first omits `billing_policy` and may go with or without a beta header. The second spells out the payer as `{"type": "billing_policy", "bill_to": "self"}` and has to carry one. The deciding factor is whether `billing_policy` is in the body, not who ends up paying. The header in question, for the Linked billing beta of Claude Platform OAuth, is `user-profiles-billing-2026-10-01`.